**Q: I've heard that for a really big Salesforce export you don't get the rows back in the response, and you have to come back for them later. Is that how it works?**

Yes, that describes Salesforce Bulk API 2.0, which is asynchronous. The salesforce-api skill in Anthropic's claude-tag-plugins repository recommends it for loading or exporting tens of thousands to millions of rows. The work follows four steps: create a job, upload data or wait, poll for status, then download the results. Loads use ingest jobs under `/jobs/ingest`, where the second step is uploading CSV data. Exports use query jobs under `/jobs/query`, where there is nothing to upload, so the client waits and polls until it can download the rows as CSV.